To land a click correctly after shrinking a screenshot, an application has to undo the shrink on the returned position. If a screen that was too big for the image limit was multiplied by a factor `scale` before being sent, Claude's `x` and `y` describe the smaller picture. In Python, the way back to the real screen is:

```python
screen_x = x / scale
screen_y = y / scale
```

Those two steps, resizing on the way out and rescaling on the way back, are sufficient. They live entirely in application code because the Claude API's computer use toolset (`computer_toolset_20260801`) takes no display dimensions and works in the pixel space of full-display screenshots.